`"small-scope"` is the value `coverage.collapsed` takes in the Claude Security plugin when a scoped scan with a small scope at medium effort collapses to a single-researcher shape instead of the full component matrix. The plugin's report spec requires the report to say this happened and to give `coverage.scopeFiles`. It describes such a run as "a fast targeted pass, still panel-verified, not an exhaustive read."